**What is the Expo connector I keep seeing on the Claude marketplace?**

It is a connector for developing, verifying, deploying and monitoring mobile apps, and the software around them, with Expo. The Claude marketplace lists it under the name Expo, with an "Add to Claude" option that opens in a new tab. Its key features fall into six groups: devices, builds and submissions, CI/CD workflows, observability, store feedback, and docs. Together these cover work from testing an app on a simulator, through submitting it to the App Store or Google Play, to reading the errors and reviews that come in afterward.